**Q: Code review question. My Claude Managed Agents loop in PHP exits on an idle event once the session isn't waiting on me. Is that the only exit condition I need?**

You need a second one: also break on `session.status_terminated`. The loop over a session's event stream has two exits. One is a `session.status_idle` event whose stop reason is anything other than `requires_action`, the value meaning the session is waiting on your client. The other is the terminated event, which needs no stop reason check.

```php
foreach ($stream as $event) {
    // handle messages and paused tool calls here
    if ($event->type === 'session.status_idle' && $event->stopReason->type !== 'requires_action') {
        break;
    }
    if ($event->type === 'session.status_terminated') {
        break;
    }
}
$stream->close();
```

`$stream` is the result of the PHP SDK's beta call `$client->beta->sessions->events->streamStream()`.